**How to Find a Code with the ICD-10 Codes Connector Under the icd10-cm-skill**

The icd10-cm-skill in Anthropic's anthropics/healthcare repository gives Claude a fixed procedure for turning a documented diagnosis into an exact ICD-10-CM code. It uses the tools of the ICD-10 Codes connector. By this point Claude has already decided which conditions belong on the claim and how specifically the clinical note documents each one.

1. **Search.** Call `search_codes` with `code_type="diagnosis"`. Build the query from the note's own wording combined with the specificity already chosen. When that choice was "unspecified," include the word "unspecified" among the search terms.

2. **Pick a result.** Accept the first result whose description matches what the note says. A result is not a match if its type, laterality or complication status contradicts the note, for instance "Type 1" where the note reads "type 2." In that case, go to the next result or refine the query once. Do not page through more than the top few results.

3. **Confirm.** Run the chosen code through `lookup_code` or `validate_code`. Each code on the claim must be valid and billable.

4. **Copy it unchanged.** The connector returns complete codes, including the 7th characters A, D and S and the X placeholders used in injury codes. Reproduce the code exactly as returned. If it has a dot, the dot stays, and if it has none, none is added. The code is not to be reformatted, stripped or extended.

These four actions are repeated for every diagnosis on the draft claim.